**Q: I review analyst notes all day and always want the original article. How does the S&P Global plugin's earnings preview cite news, and what happens when there's no link?**

News, analyst ratings and consensus estimates come from Kensho Grounding, reached through its `search` tool. For each such result, the earnings-preview-single skill in the S&P Global plugin (Anthropic's financial-services repository) requires an appendix row giving the key finding or excerpt, the search query used, and the URL that Kensho returned as a clickable link. The skill marks the URL mandatory and calls it the most important part, since readers must be able to reach the original.

```html
"[finding/excerpt]" — <a href="[URL]" target="_blank">[Source Title or Publication]</a>. Query: search("[query used]")
```

When no URL came back for a result, the row says "Source URL not available" and still includes the query.